`more than 4,000,000 characters` in a Claude Code message signals that something was over the size limit and didn't run. The limit applies to skills, commands, prompt hooks and agent hooks. If the cause was long text pasted as arguments, recovery takes three steps: save the text to a file, run `/clear`, then pass the file's path. The `/clear` step matters because the pasted text stays in the conversation.